# Test plan: asserting thinking behavior in a Go client for the Claude API

Scope: integration tests for a Go package that wraps `client.Messages.New` from the Anthropic Go SDK and fills in `Thinking`, the request field that governs Claude's internal reasoning.

## Fixtures

`Thinking` takes an `anthropic.ThinkingConfigParamUnion`. The adaptive and disabled variants are pointers, while the budget comes from a helper function.

```go
adaptive := anthropic.ThinkingConfigAdaptiveParam{Display: anthropic.ThinkingConfigAdaptiveDisplaySummarized}
on := anthropic.ThinkingConfigParamUnion{OfAdaptive: &adaptive}
off := anthropic.ThinkingConfigParamUnion{OfDisabled: &anthropic.ThinkingConfigDisabledParam{}}
budget := anthropic.ThinkingConfigParamOfEnabled(2048)
```

## Cases and expected results

1. `budget` sent to Claude Fable 5.2: expect a 400. Budgets are removed on Fable / Mythos 5/5.1/5.2, Opus 4.7+ and Sonnet 5+.
2. `off` sent to Claude Opus 5.6, Claude Sonnet 5.6 and Claude Opus 5.5, repeated across effort levels: expect a 400 each time.
3. `off` sent to Claude Opus 5 at effort `high`, its default: expect acceptance. Lower levels are accepted too.
4. `off` sent to Claude Opus 5 at `xhigh`, then at `max`: expect a 400 for both.
5. No `Thinking` field on Claude Opus 5: expect adaptive thinking, the same as sending the adaptive union.

Effort is varied through `Effort` under `OutputConfig`.

## Static check

Flag any use of `budget` with Opus 4.6 or Sonnet 4.6, where it is deprecated. It remains the correct method only for older models.

## A trap for assertions

A test that inspects the reasoning text must request it. On Fable 5/5.1/5.2, Mythos 5/5.1/5.2, Opus 4.7+ and Sonnet 5+, display defaults to omitted, which yields empty thinking text. The `on` fixture sets `Display` to `ThinkingConfigAdaptiveDisplaySummarized` for that reason, and dropping that field would leave such a test comparing against an empty string.